Priya checks her support bot's answers by reading them beside an answer key and typing yes or no in a spreadsheet. She wants a model to do this, in a form her script can tally and she can still audit.

The end-to-end evaluation in the Claude Cookbook guide on retrieval augmented generation (July 2, 2024) uses a judge model for this. In the recorded run, Claude 3 Haiku generated answers and Claude 3.5 Sonnet judged them. The judge compares a Generated Answer with a Correct Answer and replies with a `<content>` block holding an `<explanation>` and an `<is_correct>` tag set to true or false. This recorded reply has its explanation shortened:

```xml
<content>
<explanation>The Generated Answer is correct. Both answers state that an overloaded_error event corresponds to HTTP status code 529 in a non-streaming context for the Claude API.</explanation>
<is_correct>true</is_correct>
</content>
```

Priya's script can count `<is_correct>` values, and she can read `<explanation>` for disputed cases.